A design review product already has a custom tool called `screenshot` that captures mockups. Adding web browsing for Claude, the developer notices that the browsing tools include a `screenshot` too, and starts planning a rename.

No rename is required. Members of the browser use tool (`browser_toolset_20260801`), which are its individual operations, can share a name with a custom tool or with a computer toolset member. The `toolset_name` field distinguishes Claude's calls: a browser call's `tool_use` block carries `"toolset_name": "browser"` next to its `name`. The dispatch code should look at that field before deciding which `screenshot` to run.

Two limits do apply to the `tools` array. A request can contain only one browser toolset entry, and no other entry can be named `browser`. If the product also had a homemade tool named `browser`, that one would need a different name.